**Our security review lists header-only injection as the control that limits what the agent can do with our billing key. Is that accurate?**

No, it addresses a different risk. In Claude Managed Agents (beta), setting a vault credential's `injection_location` to headers only reduces exposure of the key itself. Request bodies are often assembled from content the agent has read, so a secret placed in a body is more exposed than one in a header.

Use of the key is unaffected. Code in the sandbox can still send authenticated requests to every host the credential allows, and the agent can perform any operation the key permits. The control your review needs lives at the service that issued the key: grant that key only the permissions the agent needs.